# Reply to Finance: Can We Buy Priority Tier for the Claude API?

Hi Dana,

You asked whether next quarter's budget should include a Priority Tier commitment for our Claude API usage. It shouldn't, because Anthropic has stopped selling Priority Tier capacity commitments. We never held one, so the tier is closed to us. Organizations that already have a commitment may keep using it until their contract end date.

Some background may help when you explain this to others. Priority Tier is one of three service tiers, together with Standard and Batch. The tiers were meant to let an application weigh availability, performance and predictable costs against each other according to its needs, and Anthropic now classes service tiers as legacy. The attraction of Priority Tier was that the API handles its requests before all others, which helps keep "server overloaded" errors to a minimum during peak times.

Our two workloads call for different answers.

The customer chat feature is the one where product asked for guaranteed capacity. For that need, Anthropic directs organizations to its sales team at https://claude.com/contact-sales. I suggest we open that conversation before you set a number. In the meantime the feature runs on Standard, as it does today.

The overnight job that summarizes support tickets has nobody waiting on it. Anthropic describes the Batch tier as best for asynchronous workflows that can wait, or that benefit from sitting outside an organization's normal capacity, and this job fits both descriptions. I plan to propose moving it there.

Send me your deadline and I will arrange the sales call around it.

Marco